`All()` and `NextMessage()` give Go code a view of each message as the Claude API SDK's beta tool runner works through a tool conversation. Stepping the runner with either one lets the program read a message in order to inspect or validate it. If what it reads calls for a change, the runner's public `Params` field lets it adjust the next request.